A residuals clause, as the nda-review skill in Anthropic's claude-for-legal GitHub repository describes it, lets the receiving party under an NDA use information retained in unaided memory. The skill, part of the commercial-legal plugin, treats acceptability as a playbook question, including the conditions: narrow "unaided memory" wording differs from a broader scope that covers notes or copies. Claude is told to apply the team's playbook in `~/.claude/plugins/config/claude-for-legal/commercial-legal/CLAUDE.md` and to ask the user if that playbook doesn't address residuals.